The `system` field of `client.beta.agents.create()` in the Anthropic TypeScript SDK sets the system prompt of a Claude Managed Agents agent. An agent is a persistent, versioned configuration, and `system` sits on it next to `name`, `model` and `tools`. Managed Agents calls live under the SDK's `beta` namespace.

```typescript
const agent = await client.beta.agents.create({
  name: "Code Reviewer",
  model: "claude-opus-5-6",
  system: "You are a senior code reviewer.",
  tools: [
    {
      type: "agent_toolset_20260401",
      default_config: { enabled: true, permission_policy: { type: "auto" } },
      configs: [
        { name: "web_fetch", enabled: false },
        { name: "web_search", enabled: false },
      ],
    },
  ],
});
```